# Pre-launch checklist for a test-checked agent on Claude Platform

Work through these items before an autonomous agent runs at volume.

**Response length**

- Set `max_tokens`, the cap on one response, to 64,000 for agentic work on the Claude API. Choose the maximum, 128,000, when losing a single attempt to truncation is costly.
- Stream responses of that size.
- Count `stop_reason: max_tokens` as a failed attempt.

**Spend**

- If the agent runs on Claude Managed Agents, give it a session budget, which caps what one session can spend. `max_tokens` covers only a single response, so it does not do this job.
- Set a workspace spend limit as the final backstop behind both controls.

**Effort policy**

Effort governs how much thinking, tool calling, and self-verification the model does. When outcomes can be checked, running low first and escalating only the failures is cheaper than a fixed level. In this Python sketch, `run_task` and `tests_pass` are your own helpers, and `run_task` returns the final response's stop reason with its output:

```python
def solve(task):
    for effort in ("low", "high"):
        stop_reason, output = run_task(task, effort=effort, max_tokens=64000)
        if stop_reason == "max_tokens":
            return None  # cut off: record as a failure
        if tests_pass(task, output):
            return output
    return None
```

- Confirm that the failure signal is reliable. If `tests_pass` accepts bad work, those failures ship without a second run.
- Confirm that the latency is acceptable. A task that fails the first pass spends two runs' worth of wall-clock time, and that delay on the failures is what pays for the saving.